**Finance asked me for one authoritative link on Claude API costs. Which URL?**

Send them platform.claude.com/docs/en/about-claude/pricing. Anthropic publishes complete Claude pricing there, including batch discounts and prompt caching rates.

Those two items are the reason to share that page instead of copying base prices into an email. A base figure such as Claude Sonnet 5.6's $2 per million input tokens and $10 per million output tokens doesn't reflect them. The price of a cache read also differs by model, so no single number holds for every model. One unit to explain to finance: MTok means million tokens, so $5 / MTok is $5 for every million tokens.